**Where generated output appears in a Claude Messages API response**

The model's output from `POST /v1/messages` arrives as a list of typed blocks and not as one plain string. Text comes in `text` blocks, thinking in `thinking` or `redacted_thinking` blocks, tool calls in `tool_use` or `server_tool_use` blocks, and web results in `web_search_tool_result` or `web_fetch_tool_result` blocks, among other types. The value of a block's `type` decides which fields it carries. This list is the `content` array of the `Message` object, shown here with a single block:

```json
{"content": [{"type": "text", "text": "Hi, I'm Claude."}]}
```